**Q: The hold time for `hold_key` in the Claude API beta computer toolset is in milliseconds, correct? I was planning to treat 500 as half a second.**

It is in seconds, and 500 would be over the limit. `BetaComputerHoldKeyInput`, the input of the `hold_key` action in the Claude API beta Messages reference, has two fields. The `duration` field is a number giving how many seconds to hold the key, with a maximum of 300. The `text` field is a string naming the key or key-combination to hold, written in the same syntax as the `key` action. An input that holds the Right key for five seconds is:

```json
{"text": "Right", "duration": 5}
```